**Remove this scope** deletes a Slack channel's transcripts and memory in Claude Tag, the Claude app that works in Slack channels. If protected health information (PHI) was posted in a channel where Claude is turned on, an Owner should use it immediately: on the **Channels** tab under **Claude's access**, open the channel's page and choose it from the **⋯** menu, if the menu lists it. Workspace notes that Claude saved from a public channel are stored with the workspace, so this action doesn't delete them.